**Where project tag spend appears in Claude Enterprise**

Project tags are labels, such as charge codes or client-matter numbers, that Claude Enterprise organizations attach to projects so that spend can be grouped by them. The grouped spend appears under Usage > Spend by project. Anthropic gave this location when it announced the beta on November 6, 2026, with an illustration of spend grouped by `cost_code` and each cost code's share of spend.